**A message lost along with a notice request**

A Claude Code message addressed to a teammate, a subagent, or a session beyond this machine does not go out if the same call also asks that target to report when it is idle. The refusal covers the entire call, so the attached text is not sent either. Such reports are available solely from your own sessions on the same machine, and the main conversation's Claude is the only one allowed to ask. These are the limits of idle notices, requested with `notify_when_idle` on `SendMessage` (both sessions at v2.1.236 or later).